**The API app registration in the Entra fix for Claude connectors**

The API app registration is the Microsoft Entra app registration that represents the protected API. It is where a developer registers the MCP server URL to fix `AADSTS9010010`, the error Entra returns when it rejects the `resource` value sent by Claude for a connector. The work is done in the Microsoft Entra admin center at https://entra.microsoft.com. If the OAuth client and the API each have their own registration, the URL belongs on the API's registration and not on the client's.